To cluster and visualize single-cell ATAC-seq cells after PeakVI training, the scvi-tools skill in Anthropic's Bio-Research plugin runs three scanpy calls. Neighbors are found with 15 per cell, `sc.tl.umap(adata)` produces the embedding, and `sc.tl.leiden(adata, resolution=0.5)` assigns the clusters. The neighbor step is pointed at the model's latent space through its `use_rep` argument:

```python
sc.pp.neighbors(adata, use_rep="X_PeakVI", n_neighbors=15)
```

That latent space must be saved beforehand, which the skill does with `adata.obsm["X_PeakVI"] = model.get_latent_representation()`, giving the stored representation the name `X_PeakVI`.